**Building a Slack bot for Claude Enterprise: can it open increase requests, and what states do I need to model?**

The bot can't open them. A spend limit increase request, meaning a member's ask for a higher limit, comes into existence only when that member clicks **Request more usage** in claude.ai. The Spend Limits API has no way to create one; it lets you list, read, approve and deny requests that already exist.

Your state model needs three values of `status`: `pending` (waiting for an admin), `approved` and `denied`. The last two are terminal, so a request that reaches either one stays there. Each member can have at most one `pending` request at any moment, which keeps the bot's queue to one open item per person.